**Pull request subscriptions in Claude Tag**

A pull request subscription lets Claude Tag follow one pull request and react when it updates. Claude wakes on activity on that pull request, such as a comment, a failed check, or a merge. The subscription is the one way Claude Tag reacts to GitHub events. From Slack, you can't set up a routine (standing work for Claude) that fires on other repository events, such as every new pull request.